Addepar, one of the partners with a connector in Claude for Financial Advisors, said in Anthropic's announcement of the product that the world's leading investment professionals rely on its data and intelligence foundation to manage nearly $10 trillion in assets. Addepar also said its collaboration with Anthropic brings its understanding of sophisticated investment portfolios into Claude, giving clients access to its portfolio intelligence wherever they work. Both statements are Addepar's own claims.